The Delete Environment endpoint of the Claude API (beta, `DELETE /v1/environments/{environment_id}`) accepts three headers, each listed as optional. `anthropic-version` takes a string. `anthropic-beta` takes an array of AnthropicBeta values. `anthropic-workspace-id` takes a string. Of the three, only `anthropic-beta` is an array type.